**Q: Which object gives me the raw pipe for a screen share in the Zoom Video SDK for Windows? I can't tell where it's supposed to come from.**

It comes from the share action, the object that represents one specific share stream. The SDK passes an `IZoomVideoSDKShareAction*` to your `onUserShareStatusChanged` callback, and calling `getSharePipe()` on it returns the `IZoomVideoSDKRawDataPipe*` that you subscribe to for raw frames. The example in the Zoom plugin's screen-share guide (in the `anthropics/knowledge-work-plugins` repository) checks the result and returns without subscribing if the pipe is null:

```cpp
IZoomVideoSDKRawDataPipe* sharePipe = pShareAction->getSharePipe();
if (!sharePipe) {
    return;
}
```

Here `pShareAction` is the share action argument received in the callback. One user can have several active share actions at the same time.